The report from `/analyze-bond-rv`, the bond relative value command in the LSEG Financial Analytics Plugin, has four standing parts. It includes a bond summary table, a spread decomposition showing G-spread, credit spread and residual, a table of P&L (profit and loss) under rate scenarios, and a rich/cheap assessment. The residual is the G-spread less the credit curve spread at matching maturity. A side-by-side comparison is added if the user provided a benchmark bond.